**Q: My understanding is that DoorDash handed out AI coding tools first and watched who picked them up, and only afterward chose internal champions. Do I have the order right?**

Yes, that matches how DoorDash co-founder and CTO Andy Fang described it in an Office Hours conversation with Boris Cherny, who created Claude Code at Anthropic. Early on, DoorDash's mindset was to give the tools to people, see who the early adopters turned out to be, and see what those people felt was working. After that, the company promoted success cases, whether particular projects or individuals who had done a good job. It then got those people to act as advocates within their own teams. Fang gave this account when Cherny asked how DoorDash makes people feel safe experimenting with a new way of working.